Adaptive thinking, recommended for Claude 4.6+ models on the Claude API, puts Claude in charge of its own internal reasoning: it decides dynamically when to think and how much. The developer's lever in this mode is the `effort` parameter, which balances cost against quality. In the Anthropic Go SDK, the mode is selected with the `OfAdaptive` variant of `anthropic.ThinkingConfigParamUnion`, and effort appears as `Effort` under `OutputConfig`.